**Q: My design doc just says "Claude on Google Cloud, managed agent, blocklist for web fetch." A reviewer flagged it as underspecified. What's missing?**

The doc needs to say which Google Cloud offering you mean, because the two differ in their support for web domain restrictions (`allowed_domains` and `blocked_domains` on `web_search` and `web_fetch`).

Claude Models on Google Cloud (Anthropic managed) lists two APIs for the feature: the Messages API as Available and Managed Agents as Beta. Claude Models on Google Cloud (Google managed) lists only the Messages API, as Available. All models are covered in each case.

A blocklist on a managed agent's toolset therefore matches the Anthropic managed offering and needs the `managed-agents-2026-04-01` header. On the Google managed offering, set `blocked_domains` on the `web_fetch` tool in a Messages API request.